`BetaManagedAgentsSendSessionEvents` is the object returned by Send Events (`POST /v1/sessions/{session_id}/events`), the beta Claude API endpoint for delivering events to a Managed Agents session. Its `data` field is an optional array listing the events that were successfully sent to the session. A 200 response after sending one user message looks like this:

```json
{
  "data": [
    {
      "id": "sevt_011CZkZGPp1iBcp4kaQSihUm",
      "content": [
        {
          "text": "Where is my order #1234?",
          "type": "text"
        }
      ],
      "type": "user.message",
      "processed_at": "2026-03-15T10:00:00Z"
    }
  ]
}
```